The `claude-code/mods` directory of the `anthropics/claude-code-playground` repository on GitHub holds Anthropic's sample Claude Code mods, which are plugins made of JavaScript or TypeScript event handlers. Every sample is a complete plugin with a README that says how it was built. The repository shares them as they are, without support. A sample runs with your permissions, so list its hooks (its event handlers) and calls before loading it to see what it does.